For a travel-planning agent, a developer wants a settings page that shows which service logins are stored and lets staff add another. She sketches calls to a top-level credentials URL.

In Claude Managed Agents, a credential is a single secret that lives inside a vault, the store of secrets that Anthropic manages on the developer's behalf. The URLs follow that structure, so every credential path begins with the vault's ID:

```
POST /v1/vaults/{vault_id}/credentials   CreateCredential
GET  /v1/vaults/{vault_id}/credentials   ListCredentials
```

The `POST` adds a credential, and the `GET` on the same path lists the credentials in that vault. Her settings page needs a `vault_id` before making either call. The Python and TypeScript SDKs nest the methods likewise: `client.beta.vaults.credentials.create` and `client.beta.vaults.credentials.list`. They also set the `managed-agents-2026-04-01` header that this beta product requires.